# MCP limits and protocol negotiation in Claude Code 2.1.295

The Model Context Protocol (MCP) is the open standard through which Claude Code connects to servers that offer tools. Version 2.1.295, released on October 8, 2026, changed three rules about how much a server can send and which protocol version is used.

The first rule concerns tool descriptions. A description can reach the model up front or be loaded later through tool search. For descriptions loaded through tool search, the release raised the cut-off from 2,048 characters to 16,384. A server author with a 6,000-character description therefore gets the whole text through on that path, while text beyond character 16,384 is still cut.

The second rule concerns message size on one transport, meaning the channel that carries messages between client and server. WebSocket servers, configured as `ws`, were brought under the limit the other transports already had. A message larger than 16 MiB stopped being parsed, and it closes the connection. The two limits differ in consequence: a long description is shortened, whereas an oversized WebSocket message ends the link to the server.

The third rule concerns claude.ai connectors. On installs that fetch no flags, connectors began negotiating MCP protocol version 2026-07-28 by default. A user who wants to opt out sets an environment variable:

```bash
MCP_PROTOCOL_NEGOTIATION=legacy claude
```

To confirm that an install is recent enough for these rules to apply, run `claude --version`.